**Briefing: the World Monitor plugin for Claude**

World Monitor is a plugin in the Claude marketplace, listed at claude.com/marketplace/plugins/world-monitor. Its listing describes its purpose as "Source-backed global intelligence in Claude," meaning information about world affairs that stays tied to where it came from.

*Where the data comes from.* The plugin draws its material from the World Monitor MCP server. MCP stands for Model Context Protocol, and an MCP server is a service that supplies data or tools to an assistant such as Claude.

*What it covers.* Six kinds of content come from that server:

- world news briefs
- country risk
- armed conflict
- maritime chokepoints (narrow sea passages that shipping has to pass through)
- natural hazards
- market snapshots

*How answers are framed.* Alongside the data connection, World Monitor includes skills, which are packaged instructions that guide how Claude handles a kind of task. According to the listing, these skills keep three things in every answer: sources, observation times and data gaps. A source identifies where a piece of information originated, an observation time says when it was seen or recorded, and a data gap marks something that is missing.

*How the parts relate.* The marketplace description pairs the two components. The World Monitor MCP server provides the news, risk, conflict, chokepoint, hazard and market information, while the skills are what the listing credits with carrying attribution, timing and known gaps into each reply.